A controller adds up the token usage of every team for a quarterly review and gets a number larger than the whole company's figure. The team numbers came from the legacy Claude Enterprise per-user report, `GET /v1/organizations/analytics/user_usage_report`, called with a `read:analytics` key and `group_by[]=rbac_group_id`, which breaks usage out by RBAC group (team).

That grouping follows any-membership semantics. A user who belongs to several groups contributes their full usage to each of those groups' rows, so a designer in both a product group and a marketing group is counted twice when the rows are added. The named-group rows overlap, and their sum can exceed the organization total. For the true total, the controller runs the same query without `group_by[]`. New integrations should be built on `GET /v1/organizations/analytics/usage` in the Usage and Cost Analytics API.